**Q: We haven't got any automation set up yet. Having our supervisor ask Claude for Manufacturing for the report by hand feels like using it wrong. Is it a second-rate option?**

A: The plugin's scheduling document doesn't see it that way. It calls a person a legitimate trigger for the morning report and says that this is where most plants will start. By its account, saying "morning report" at 6:15am produces the same artifact as the other triggers, which are Claude Code's own scheduling and an operating-system scheduler. The document puts the cost to the supervisor at two minutes, compared with the ninety typically spent assembling the report by hand.